A hardware store's engineer wants to wire a shopping assistant to the company's services personally. The open questions are how a signed-in customer is identified, how screws sold in many lengths are represented, and how a full cart reaches checkout.

Claude for commerce, an open-source blueprint for agents on Claude, can be adapted by hand, and the core of that work is the backend interface. The shopping agent reaches your systems through a single interface that you implement over your catalog, cart, preferences, order, policy, and fulfillment services. The merchant agent has its own interface for analytics, catalog, inventory, pricing, and campaign systems.

The repository's backend guide walks through four areas: identity and credentials, ordered flows, checkout hand-off, and products with options. Three of them match the engineer's questions directly. No method on the shopping interface places an order or moves money.